Before sending a Claude API request with thinking turned off, it helps to count the keys inside `thinking`. One key, `type`, is correct. A second key is a problem whenever the type is `"disabled"` or, on Claude Sonnet 5.5, `"between_tools"`, because the API returns a 400 `invalid_request_error` for the extra input. The fields to look for and strip out are `block_binding`, `display` and `budget_tokens`. None of them is accepted with those two types, whether sent singly or together.